Tee-time questions at a group of public golf courses go to an assistant built on Claude. It's been live all season, and the developer hasn't looked at a conversation since spring. A course manager mentions that one visitor seems to spend hours rewording requests to get the assistant off the subject of golf.

A limit needs watching after launch. For a non-promptable offering, in which the product enforces what end customers can send or see, Anthropic lists monitoring among the guardrails that keep limits working. It has two parts. The developer watches for replies that go past the limit, such as answers unrelated to tee times. And when someone repeatedly tries to get around the limit, as this visitor does, the product throttles that person, slowing how much they can send, or blocks them.